ClaudeForFoundationModels 0.2.0, from the anthropics/ClaudeForFoundationModels repository, added server-side fallbacks on 2026-09-09. They were one of four features listed for that release. The other three were the models `claude-fable-5` and `claude-fable-5-1`, attribution of requests to a user profile, and a breaking change that adopted Xcode 27 beta 5 and replayed assistant turns as the API sent them.